A developer on a treasury team wants to see exactly what request goes out when a colleague asks Claude to look up one on-chain transaction, and why values come back in dollars.

In the TRES Finance plugin for Claude Code, the `tres-tx-story` skill fetches the transaction with a GraphQL query named `GetTransactionByHash`. The user's hash is passed as the `identifier`, the result is limited to one, and the currency variable is set to `"usd"`. Shortened to a few of its fields, the query reads:

```graphql
query GetTransactionByHash($hash: String!, $currency: String) {
  transaction(identifier: $hash, currency: $currency, limit: 1) {
    results {
      id
      identifier
      platform
      timestamp
      success
    }
  }
}
```

The variables are `{ "hash": "<user_provided_hash>", "currency": "usd" }`. The full query also requests addresses, contract details, classification and `children`, the individual token movements. It goes through the `TRES Finance MCP` server.